Dmitri develops a storage service that checks callers and caps requests on its main entry route. A teammate added an optional second way in, and Dmitri asks whether those protections carry over.

The Configuration Interaction Audit, stage 3 of the attack-surface-analysis skill in the Claude Security plugin for Claude Code, lists two patterns for this case. Split enforcement is a check configured on one entry path while another option opens a second path to the same handlers without it. Limit bypass is a limit enforced on the primary path while another option enables an alternate path without it. Bypasses like these never appear in the check's own guard condition, so the audit has Claude enumerate the paths that reach the protected resource.